While cleaning up old tickets, a developer for a municipal transit app finds a note from a predecessor: "The thing that signs our proxy's certificate will expire someday. Find out when." The proxy is part of the link between Claude and the agency's route-planning tools.

In a Claude Enterprise MCP tunnel, that signer is the certificate authority (CA). It signs the server certificate, which in turn identifies the proxy to Anthropic. A CA that the tunnel stack's setup component creates lasts 5 years, and requests fail when it expires.

Replacing it takes two people. An Owner (Owner or Primary Owner) creates a new setup token in claude.ai, and the developer uses it to replace the CA. The original setup token can't be reused, since setup tokens last only 1 or 7 days.